Correcting or redacting a memory that came from a self-hosted Claude Managed Agents sandbox (beta) follows the cloud-session procedure. Redaction and memory versions function identically, and the Claude Console still lets you view and edit what a memory store holds. To trace the reads and writes that the agent itself made, look among the regular tool events, because that is the form they take in the session's event stream.